An unanticipated adverse device effect could be considered a serious adverse event (SAE), according to the FDA clinical protocol template in Anthropic's clinical-trial-protocol skill. For Investigational Device Exemption (IDE) studies, the template quotes 21 CFR 812.150(a)(1). Under it, the investigator submits a report of any such effect occurring during an investigation to the sponsor and the reviewing Institutional Review Board (IRB). The report is due as soon as possible, and no later than 10 working days after the investigator first learns of the effect.